### Picking up interrupted work in a reopened cloud session

Getting background work going again is up to you after a Claude Code cloud session in an Anthropic-hosted environment loses its VM and you reopen it. Claude is told by Claude Code which shell commands and subagents were halted, including which subagents are resumable without starting from scratch. You can then request reruns of the commands you want and have the subagents' work continued. Recurring work scoped to the session also needs setting up anew, either by asking Claude to schedule those tasks once more or by entering your previous `/loop` command again.